Comic pages reach a small publisher's alt-text tool by different routes: artists' fresh PNGs sit in memory, back-catalog art is hosted on the web, and some covers were already uploaded to Anthropic and have ids. The developer wonders whether everything must be forced into one format first.

No single format is required. In the Claude API C# SDK, a picture is an `ImageBlockParam`, and its `Source` can be any of three types:

- `Base64ImageSource` carries the encoded image in `Data` along with a `MediaType` such as `MediaType.ImagePng`. It fits the fresh PNGs.
- `UrlImageSource` has a `Url`, which suits the hosted art.
- `FileImageSource` refers to a Files API id, which covers the uploaded covers.

The first two look like this, with `pageData` holding a base64 string:

```csharp
new ImageBlockParam { Source = new Base64ImageSource { Data = pageData, MediaType = MediaType.ImagePng } },
new ImageBlockParam { Source = new UrlImageSource { Url = "https://example.com/issue4.jpg" } },
```

Whichever source it uses, the block belongs in the user message's `List<ContentBlockParam>`.